To stop an overnight data-cleanup agent from hanging, an engineer at a fitness-club chain is tempted to say yes automatically whenever it pauses for permission.

Claude Managed Agents does expect an answer to a paused tool call, but a blanket yes is the wrong one: never answer `allow` to every paused call. The reply is a `user.tool_confirmation` event whose `tool_use_id` is the paused event's `id` and whose `result` is `"allow"` or `"deny"`. The decision belongs to the developer's own code, which asks a person or applies a rule. For an unattended run like this one, the answer is `deny`. Using the beta sessions API in the Anthropic TypeScript SDK:

```typescript
if (event.evaluated_permission === "ask") {
  await client.beta.sessions.events.send(session.id, {
    events: [
      { type: "user.tool_confirmation", tool_use_id: event.id, result: "deny" },
    ],
  });
}
```

A daytime version with a staff member present could send `"allow"` for the calls that person approves.